`agent: null`, passed to `applyFlagSettings()` in the TypeScript Agent SDK (streaming input mode only), runs the main thread with no agent starting with the next turn. It does not restore the `agent` option of `query()` or an `agent` from a settings file. If the cleared agent had applied its own model, the session goes back to the model it resolved at startup.

```typescript
// q is the Query object returned by query()
await q.applyFlagSettings({ agent: null });
```